**Q: I run sales for a small company and I'm not technical at all. If I hook Leadfeeder up to Claude, what can I actually ask it to do? Do I have to learn special commands?**

You ask in plain language. Leadfeeder, which shows the companies visiting your website and how well they match your ideal customer, describes five kinds of request in its Claude marketplace listing. You can have Claude find the right-fit companies showing interest this week, see what those companies viewed, enrich them with the right contacts, build and tag lists, and check your usage. A first request might be, "Which companies that fit us well showed interest this week, and what did they look at?" You could follow it by asking Claude to add contacts for those companies and put them on a list.